To save money, the developer of an incident-investigation agent on the Claude API changes the model partway through a session. A capable model does the diagnosis, a cheaper one takes a few turns to skim log files, and then the conversation switches back. The prompt cache stops hitting around those changes.

Switching models mid-session invalidates the prompt cache, the mechanism that reuses the unchanged opening part of a request. The workaround is to keep the main agent loop on one model throughout and spawn a subagent, a separate agent handling a sub-task, on the cheaper model. Here the log skimming goes to the subagent, while the diagnosis conversation never changes model and avoids that invalidation.

For an agent running on Managed Agents, the same arrangement is expressed by making the cheaper-model subagent a `multiagent` roster entry.